A news digest app on the Claude API trims its follow-up requests by sending a shorter tool list, and web search is among the entries it drops. The follow-up fails with an error containing `was found without a corresponding ... block` and ending with ``but no `web_search` tool was provided``.

The search was a server tool still waiting to run: its `server_tool_use` block had no result block yet. An ending of the form ``but no `<name>` tool was provided``, where `<name>` is the tool's name, means the request no longer defines that tool. The ending `is not available after the last message` means the same thing.

The app should send the same `tools` array as in the previous request. If the waiting call is an MCP tool, shown as an `mcp_tool_use` block, it must also send the same `mcp_servers`.